**Q: Odd one. A skill saved on my laptop works in Claude Code in the terminal, but Cowork ignores it. My company has the HIPAA configuration applied. Is something broken?**

That matches the expected behavior. On a HIPAA-ready Claude Enterprise plan with the HIPAA configuration applied to Claude Code (local mode) and Cowork (local mode), skills and plugins stored on a member's computer work in the terminal and in the Code tab of Claude Desktop, unless managed settings turn them off. Cowork has the opposite default: they stay off there until an Owner turns on Skills in Organization settings > Plugins & skills, in the "Policy" tab. Wherever you use them, these locally stored skills and plugins are not covered under Anthropic's Business Associate Agreement (BAA).